# Comparing the Connected Sources of the Cash Flow Snapshot Skill

Each connector supplies something different to the cash-flow-snapshot skill, the 30/60/90-day forecasting skill in Anthropic's Small Business plugin. AR means accounts receivable, which customers owe, and AP means accounts payable, which vendors are owed.

| Source | What the skill pulls | Role in the forecast |
|---|---|---|
| Ledger | Bank and cash balances with as-of date; AR aging report; AP; recurring fixed costs | Opening balance, amounts due in and out |
| Gusto | Next payroll run's date, expected amount, regular pay-schedule cadence | Real payroll numbers |
| PayPal, Stripe, Square | Settlement history: transaction date, amount, settlement date | Average payment delay and its variance per source |
| Shopify | Orders (`list-orders`) and payout timing | Inflow |

The ledger's AR aging report lists customer name, invoice amount, invoice date, due date and days outstanding. Its AP data gives vendor name, amount due and due date. Recurring fixed costs include rent, payroll and subscriptions. MYOB is an exception on one point: it holds no balance to use as the opening figure.

Gusto overlaps with the ledger on payroll. When it is connected, its figures replace payroll inferred from recurring transactions. If the two disagree, the skill directs Claude to trust Gusto for timing and amount and to state that in the output.

For the three payment processors, delay is computed from settlement lag, the gap between transaction date and payout date. Shopify can support a forecast by itself, as it is often a commerce business's largest inflow. Its payout read may fail, though, because the connector's scopes exclude Shopify Payments. In that case Claude must never infer a lag; it asks the owner for the payout schedule and models from that.